By evening, Lena's commit history reads "stuff", "more stuff", and "fix". Meanwhile her open-source project's issue tracker fills up faster than she can sort it, and pull requests sit unreviewed.

Claude Code helps with both problems because it operates git directly. It stages changes, writes commit messages, creates branches, and opens pull requests. To replace her vague messages, Lena runs this in her repository:

```bash
claude "commit my changes with a descriptive message"
```

The review and sorting backlog belongs in continuous integration (CI), the automated pipeline attached to a repository. There, Claude Code can automate code review and issue triage through GitHub Actions or GitLab CI/CD, so Lena picks whichever of the two matches where her project is hosted.